**On Google Cloud, which beta headers turn on Claude's fallback credit? I've seen two different answers.**

Both can be correct, because the answer depends on who manages your offering. Fallback credit, a Messages API beta that cuts the cost of retrying a refused request on another model, has these headers on Google Cloud:

- **Claude Models on Google Cloud (Anthropic managed):** any of `fallback-credit-2026-07-01`, `server-side-fallback-2026-07-01`, `fallback-credit-2026-06-01` or `server-side-fallback-2026-06-01`.
- **Claude Models on Google Cloud (Google managed):** `fallback-credit-2026-07-01` or `fallback-credit-2026-06-01`.

The `server-side-fallback-*` headers appear only for the Anthropic managed offering. If your code has to run against both, choose a `fallback-credit-*` header, since each offering accepts those.